`gcloud auth application-default print-access-token` confirms whether your Google Cloud identity works outside Claude Code. Use it when the error `Google Cloud credentials expired or invalid`, a 401 from Google Cloud's Agent Platform, comes back after you have already refreshed your credentials. Run it in the same shell you use for Claude Code:

```bash
gcloud auth application-default print-access-token
```

Skip this check if the hint says credentials are managed by this environment.